Mei designs a dashboard for a remote music school. She wants the message panel in a sidebar, the attendee list in a drawer, and one button that clears every panel away during a performance.

The Zoom Video SDK UI Toolkit, a prebuilt video interface library, offers paired show and hide methods for individual pieces of its interface. The Zoom plugin's `ui-toolkit/web` skill lists four pairs, for chat, users, controls and settings, and each method takes a `container` element:

```javascript
uitoolkit.showChatComponent(container);
uitoolkit.hideChatComponent(container);
uitoolkit.showUsersComponent(container);
uitoolkit.hideUsersComponent(container);
uitoolkit.showControlsComponent(container);
uitoolkit.hideControlsComponent(container);
uitoolkit.showSettingsComponent(container);
uitoolkit.hideSettingsComponent(container);
uitoolkit.hideAllComponents();
```

Mei passes her sidebar element to `showChatComponent` and her drawer element to `showUsersComponent`, then uses the matching `hide` methods to close them. Her performance button calls `hideAllComponents()`, the one method in the list that takes no argument.